"List my recent agent sessions and summarize which ones errored" is a request that can be fulfilled without writing any integration code. The same goes for "Upload every PDF in `./reports` to the Files API and print the resulting IDs" or for locating the point in a session's events where an agent got stuck. Install and authenticate `ant`, the command-line tool for the Claude API, then give the request to Claude Code, which executes the `ant` commands, reads the structured output and works from it.